The `workflows` key inside `multiagent` turns on dynamic workflows for an agent in Claude Managed Agents. Dynamic workflows let the agent run many agents in phases as a background workflow run. The `multiagent` object takes the type `multiagent_20261001`, and its nested `workflows` object takes the type `enabled`:

```
multiagent: {type: "multiagent_20261001", workflows: {type: "enabled"}}
```